Requests from a Claude Enterprise organization's current members for the same directory connector are collected into one object, which is looked up by the connector's `directory_connector.id` because it lacks a separate ID. The beta Approve Connector Request endpoint of the Claude Admin API sends this object back as its response. It is a `BetaConnectorRequest`, marked with `type: "connector_request"`.